**Runbook: trialing a new Claude configuration, stage by stage**

**Stage 1: build the suite.** Select a few tasks from production logs in proportions that mirror real traffic. Write an outcome check for each one; passing tests, a closed ticket and a correct row count are typical. *Output:* a sheet with score and cost per task side by side.

**Stage 2: verify the cost column.**
- For agent loops, compare `cache_read_input_tokens` with `input_tokens` plus `cache_creation_input_tokens`. Cache reads should dominate the input. If they are small, check that prompt caching is engaged and that the prefix is identical from request to request.
- If compaction or the beta advisor tool is on, the top-level `usage` totals omit some tokens. Add up `usage.iterations` instead, with `advisor_message` entries priced at the advisor model's rates.

**Stage 3: draw the baseline.** Test every model tier at several effort levels, since the default is only one point. Plot score against spend. *Output:* one curve per model.

**Stage 4: decide on a second model.** Proceed only when the curves show a gap that effort can't close. Add the multimodel strategy that fits the work and repeat the suite. *Gate:* the combination beats the single model's entire curve.

**Stage 5: shadow.** Run the winner in shadow on a slice of traffic before cutover.

**Stage 6: keep measuring.** Leave the suite running after the switch. Anthropic's published figures use the list prices in force when they were measured and drift as models and prices change. They also shift with properties of your workload: its escalation rate, how cleanly tasks split, and transcript length.